**Got a Claude API response with a code execution call but no result for it. Bug?**

Check whether the same response also contains a call to one of your client tools, meaning a tool that your application runs itself. If so, this is expected. When Claude calls a client tool alongside the code execution tool, the Messages API returns the code execution call with its result still missing.

To get that result, run your client tools and send back their `tool_result` blocks. The code execution output then shows up in a later response. Supply results only for your own tools; the API runs code execution commands on the server, so you neither execute them nor write a `tool_result` for them.